**A cleanup job living next door**

A podcast-network newsletter writer shares the `inference` namespace on EKS with a nightly cleanup job. Each has its own Kubernetes service account, and only the writer has any reason to call the Claude API.

Workload Identity Federation (WIF) settles this in the federation rule, whose `subject_prefix` is matched against the pod token's `sub` claim. To pin the rule to one namespace and service account, give the exact `system:serviceaccount:<namespace>:<name>` value, with no `*` after the `system:serviceaccount:` prefix:

```json
"subject_prefix": "system:serviceaccount:inference:inference-worker"
```

Writing `system:serviceaccount:inference:*` would be wrong here. The trailing `*` makes it a prefix match, so the cleanup job's service account would match too. That looser form suits only a namespace in which every service account should map to the same Anthropic service account.